Claude Motion is the kind of Claude artifact for animated work. It is best for an animated explainer, an animated chart or an animated product walkthrough. The feature is in beta and is offered on Team and Enterprise plans. A person on one of those plans can specify Claude Motion in a request, or describe the work and let Claude pick the kind of artifact that fits.